**Q: I've blocked the Claude Office add-in from running on documents with a certain label. That also stops people attaching those files in another document's conversation, doesn't it?**

No. An `access_policies` statement does exactly what it says and implies nothing more. Denying `addin.access` on `open_file` for a label doesn't stop that document from being uploaded into a different document, and an upload rule doesn't stop the add-in from running on it. Blocking a label in all its forms takes two statements, one on `open_file` and one on `uploaded_file`:

```json
[
  {
    "effect": "deny",
    "action": "addin.access",
    "resource": {
      "type": "open_file",
      "identifiers": [{ "type": "mip_label_guid", "equals": "<guid>" }]
    }
  },
  {
    "effect": "deny",
    "action": "file.upload",
    "resource": {
      "type": "uploaded_file",
      "identifiers": [{ "type": "mip_label_guid", "equals": "<guid>" }]
    }
  }
]
```